`clinpgx-database` and `fda-database` are the two pharmacology and safety skills in Claude Science, Anthropic's agentic research app. Both are pre-built Python skills that, if enabled, query a public scientific database on the scientist's behalf. `clinpgx-database` draws on ClinPGx (PharmGKB) and is used to check gene–drug interactions, CPIC dosing guidelines, or allele function for a pharmacogenomic question. `fda-database` draws on openFDA and searches adverse event reports, recalls, drug labels, device 510(k)/PMA records, or UNII identifiers.